`result.custom_id` and `result.result.type` are both present on each item that `client.messages.batches.results(batch.id)` yields in the Anthropic Python SDK. The first tells which request of the Claude Message Batch the item came from, and the second states the outcome. Anthropic's end-to-end example accesses `result.result.message` solely for items whose type is `"succeeded"`; every other item is passed over.

```python
for result in client.messages.batches.results(batch.id):
    if result.result.type == "succeeded":
        msg = result.result.message
        print(result.custom_id, msg.content)
```